Win32, WinForms and WPF are the three UI integration options that the Zoom plugin's video-sdk/windows skill describes for the Zoom Video SDK on Windows. A Win32 native C++ app calls the SDK directly and uses the Canvas API, where the SDK does the rendering. A WinForms (.NET) app goes through a C++/CLI wrapper and uses Raw Data. A WPF (.NET) app also goes through a C++/CLI wrapper and uses BitmapSource. All three are documented in `examples/dotnet-winforms/README.md`.